Conversation history and Claude's newly generated output have to fit together inside a single token limit on the Claude API. For most Claude models the limit is 1M tokens, the largest size available, and for some models it is 200k tokens. A long history therefore leaves less room for the reply. This limit is the size of the model's context window, and because it depends on the model, a developer should check it for the model in use.